**Wording an error message for a channel that can't be read**

A tool that reports "this Slack channel doesn't exist" may be claiming too much. The channel or workspace could be real and simply not owned by your organization, and the response would be identical. A message such as "not found or not owned" fits both cases. This applies to the `404` status in the Claude Tag API, the beta that only Claude Enterprise organizations can call.